# Worked example: reconciling a Uniswap V4 position in the TRES balance validation skill

Suppose an EVM wallet tracked in TRES Finance holds a Uniswap V4 position. The `tres-asset-balance-validation` skill in the TRES Finance plugin for Claude Code would compare it with DeBank in four moves.

**First, the NFT row goes.** A `UNI-V4-POS` token is a position NFT, so it is removed from the regular balance comparison. Rows for the position's underlying tokens replace it. `UNI-V3-POS`, `RCL`, `SAB-LOCKUP`, `SLP` and `STEER` are other examples of tokens treated this way.

**Second, the TRES side is summed.** The `getStatelessWalletsPositions` query returns each position with a `children` list of tokens. A Uniswap V4 or QuickSwap position can list one token more than once, for instance as supply and as unclaimed rewards, so the children are aggregated by symbol:

```python
def aggregate_children(children):
    agg = {}
    for c in children:
        sym = c['symbol']
        amt = float(c['amount']) if isinstance(c['amount'], str) else c['amount']
        if sym not in agg:
            agg[sym] = {'amount': 0, 'assetIdentifier': c.get('assetIdentifier', '')}
        agg[sym]['amount'] += amt
    return agg
```

The position's `displayName` identifies its protocol and token composition.

**Third, the DeBank side is extracted.** Within the `all_complex_protocol_list` response, each protocol has a `portfolio_item_list`. Supply tokens come from `asset_token_list` and rewards from `reward_token_list`. The protocol `name` and the item `name`, such as "Liquidity Pool", form the label.

**Fourth, the two are paired.** The skill matches on protocol name (first word, case-insensitive) and on overlapping token symbols among the children. Where TRES has data for a token, the amounts are compared, a delta % is computed, and the token is marked match, minor or major. Where TRES has none, the token gets `position` status, shown with a purple badge.